The `/v1/agents` `request` log line tells you whether the standard setup for workload authorization grants (beta, per-agent OAuth tokens) fits a self-hosted Claude Managed Agents server. List agents through the API before allowing hosts, then read a server's `info`-level log. Go on only if that call's line has status `200` and no `workspace` field. If the line is missing or has another status, fix the call or the log level and try again. If it has a `workspace` field, stop, because the steps can open other hosts.